# Worked example: one channel's instructions in Claude Tag

An organization runs Claude Tag (Claude in Slack) with an Engineering workspace that contains `#mobile`. Custom instructions, the standing guidance Claude reads in every session, are set at all three scopes:

| Scope | Text |
| :- | :- |
| Slack | Keep replies short. |
| Workspace | File tickets in the engineering tracker. |
| Channel | Label tickets with the app version. |

**Step 1: what Claude receives.** In `#mobile` the three texts are concatenated with Slack first, then the workspace, then the channel. The channel line adds to the other two and replaces neither.

**Step 2: a member edits.** Priya, who is in the channel and in the Claude organization, opens the **Configure** page from the footer of a Claude reply and adds a line. She never visits admin settings. The edit is permitted because **Channel member edits** is **Inherit** at every scope, each following its parent, and an all-inherit chain resolves to **Allow**. An admin who opens the channel's page sees her line, since both places write the same instructions.

**Step 3: the workspace is locked.** **Channel member edits** is set to **Block** on the Engineering workspace's page. Channel instructions are now locked in every channel beneath it. Priya can't change the instructions, the channel's default model or its **How Claude participates** setting. **Block** on the **Slack** page would lock the channels of all connected workspaces.

**Step 4: the manager edits.** Tomas is the channel manager assigned to `#mobile`. He can still change all three items from the Configure page there.